# How to cancel a Claude Pro, Max, or Ultra subscription

You can cancel a Pro, Max, or Ultra plan whenever you like, but you have to do it from the platform where you signed up. Check your next billing date first. Cancelling at least 24 hours ahead of that date is what prevents a charge for the next period.

**If you signed up on the web (claude.ai) or Claude Desktop for Mac, Windows, or Linux**

1. Log in to your account in a web browser, or open the desktop app.
2. Click your initials or name in the lower left corner.
3. Choose "Settings" from the menu.
4. Go to Settings > Billing.
5. Click the "Cancel" button.

**If you signed up in Claude for iOS**

The subscription and its payment are handled directly on your iOS device.

1. Open the side menu.
2. Tap the gear or your initials at the bottom.
3. Tap "Billing."
4. Select "Manage subscription" and follow the cancellation prompts.

**If you signed up in Claude for Android**

Your Android device handles the subscription and its payment directly.

1. Open the side menu.
2. At the bottom, tap the gear, or your initials or photo.
3. Tap "Billing."
4. Tap "Manage subscriptions" and follow the prompts in Google Play.

**After you cancel**

The plan does not stop on the day you cancel. The cancellation takes effect when the current billing period ends, and you can keep using Pro, Max, or Ultra until then.